**Drafting an internal wiki page, and I wrote "CMEK covers 100% of records, no exceptions." Accurate?**

No, that line needs fixing. Customer-managed encryption keys (CMEK) encrypt stored data under your key, but Anthropic may preserve specific records under Anthropic-managed encryption in three narrow cases:

1. Anthropic is required by law to retain the records.
2. There is an exigent risk of serious harm.
3. There is a violation of Section D.4 of Anthropic's Commercial Terms of Service, or of equivalent terms in another applicable agreement that the customer has with Anthropic.

Your page should also note that safety screening metadata, which is derived from automated safety scans and isn't conversation content, is retained under Anthropic-managed encryption and stays readable after key revocation.